# Which calls can be async, and what to do when a tool goes away

In the Claude Messages API, an async tool call can receive a running result, which marks it as still in progress, and then late results as the work advances or ends. Whether a call qualifies depends on the kind of tool and on who made the call.

The moment of definition is no obstacle. With mid-conversation tool changes, a beta feature, a `tool_addition` block defines a custom tool partway through a conversation, and calls to that tool can be async.

The maker of the call does matter. With programmatic tool calling, a `tool_use` block has a `caller` field, and a value that names code execution means that Claude's code made the call. Such a call can't be async, so the application answers it with a final result. The message isn't reserved for it: a late result for a different call can go alongside.

Consider a support agent whose `bulk_refund` tool must be shut off while one refund call is still running. On a model with mid-conversation tool changes, the application keeps the tool's definition and withdraws it with a `tool_removal` block. The running call is unaffected in one important way: it still accepts late results after its tool is withdrawn, so the refund's outcome can be delivered.

On a model without mid-conversation tool changes, there is no block to send. The application instead answers any further `bulk_refund` call with a `failed` result that says the tool is no longer available.